A developer of an inventory tool for craft breweries has usage logs from a coding agent and wants one number showing what reusing repeated context saves. Anthropic's method for its prompt caching factors works from recorded counts alone. It re-priced the token counts of Claude Opus 5.5 and Claude Sonnet 5.5 runs over 478 SWE-bench Pro problems. The numerator is the token cost with every input token charged at the input price and output tokens left unchanged. The denominator is the cost as a customer's organization is metered: each request's prior prompt is a cache read, its new tokens are a 5-minute cache write, and a task's first request counts as a cache write. The developer can do the same division on the logs, using the cache-read price of the specific model that ran.